Fatima's monitoring vendor issued a new access token and retired an old routing header. She wants to swap the token that accompanies her organization's Claude spans and drop the old header, leaving a third one untouched.

The `headers` map of the Claude API's beta Update a Telemetry Destination endpoint (`POST /v1/organizations/telemetry_destinations/{destination_id}`) does this. A telemetry destination sends its registered headers with every delivery, and the API merges the map into them by name, ignoring case. A string sets or replaces a header, `null` removes it, and headers left out don't change.

Setting a value requires `endpoint_url` in the same request, and the current URL is accepted. With four or more other headers stored, their values must be resent too.

```json
{
  "endpoint_url": "https://otel.example.com",
  "headers": {"x-vendor-token": "NEW_TOKEN", "x-legacy-route": null}
}
```